Backstage crews at a touring theater company photograph props as they pack the trucks. The company's lone programmer has a prototype built on Claude Managed Agents that reads those photos and updates the inventory list. Management then asks for it to run on Microsoft Foundry, where the company's other tools live.

That move changes the design. For vision, Claude's image understanding, Microsoft Foundry lists the Messages API and has no entry for Managed Agents. The same holds for two other platforms: Amazon Bedrock (bedrock-runtime) and Claude Models on Google Cloud (Google managed).

The programmer has two routes. One is to rebuild the prop reader on Foundry as Messages API requests with `image` content blocks, which all models support there. The other is to keep the agent and run it where Managed Agents vision is listed: the Claude API, Claude Platform on AWS, Claude Models on Google Cloud (Anthropic managed), or Amazon Bedrock (base64 sources only).